**Comparison: Four Claude-Based Startups Where Domain Expertise Leads**

Among the founder stories in Anthropic's "The Founder's Playbook: Building an AI-Native Startup," four turn on knowledge of a field. They differ in whose expertise matters and in what Claude does.

| Company | Whose expertise | Product |
|---|---|---|
| GC AI | Its founders' domain expertise | Claude-powered legal platform |
| Wordsmith | A lawyer-turned-CTO | Legal technology for in-house teams |
| Kindora | A nonprofit executive | Matching of charities with funders |
| Anything | Its users' own expertise | Software built without writing code |

**The two legal companies.** GC AI and Wordsmith both serve in-house legal teams. GC AI is designed around how those teams actually work, with company-specific playbooks, cross-functional stakeholders and variable risk tolerance thresholds. At Wordsmith, Claude is the reasoning engine behind contract review, agreement drafting and document review, and the engineers also use Claude Code, Anthropic's coding agent, to build and evolve the platform.

**The nonprofit case.** Kindora's builder used Claude Sonnet to create the matching tool, which filters thousands of matches down to the few worth pursuing. An MCP (Model Context Protocol) connector lets nonprofits reach Kindora's prospecting tools directly within Claude.

**The platform case.** Anything moves the expertise to the customer. It is powered by Claude and the Agent SDK, and its AI agent handles the full build so that solopreneurs can concentrate on what they know. The guide reports that Anything has helped 1.5 million users turn ideas into working software products, one of them a non-technical founder who built a full recruiting platform and was already selling it.